A data engineer runs one job that collects Claude configuration for several organizations with a single API key. His code fills in `false` for any flag that is missing, and now the dashboard says that report attribution is disabled in most of the organizations. Their admins disagree.

The default is the likely culprit. In the Compliance API's effective organization settings, returned by `GET /v1/compliance/organizations/{organization_id}/settings`, the `smart_reports_attribution_enabled` setting can be omitted when the API key was not created in the requested organization. Its absence does not mean the setting is off.

He should show a missing `smart_reports_attribution_enabled` as unknown instead of false. The omission condition is tied to where the key was created, so that is the first thing to compare for each organization where the entry is absent.